**Q: My script sums the Analytics API cost report for our tagged Claude projects, assuming dollars. The numbers look huge, with odd decimals, yet some projects seem undercounted. What am I missing?**

Two things to check. `GET /v1/organizations/analytics/cost`, the beta cost report used with project tags on Claude Enterprise plans, returns amounts in cents, not dollars, and they can include fractions of a cent. They already include your organization's discount, so don't apply it again, and they may not match your invoice.

The undercount may come from paging. Each call returns up to 1000 rows. If `has_more` is true, more rows remain, and your totals will come up short unless you keep paging until it no longer is.